Client-side compaction and client-side pruning each have one valid form on Claude models that run the preserved-thinking check, the check that compares the conversation as sent to the Claude API. The valid compaction replays nothing earlier: the history becomes one summary message. The valid prune, in which old tool results are collapsed to short extracts, is followed by the client dropping every later thinking block, and the reasoning in those blocks is lost.